**Q: Can winning an award actually leave a small organization worse off than losing it?**

Yes, in the view of the go/no-go reference in the grant-rfp-writer skill of Anthropic's Small Business plugin. It holds that winning something the organization cannot deliver is worse than losing it, because failure damages past performance, the asset that wins later work. For a small organization, it says, one bad performance record closes a lot of doors.

Its fourth check, capacity to deliver, asks whether a won award can really be delivered. That check looks at four things: staff availability, cash flow through a reimbursement-based award, the reporting burden measured against admin capacity, and geographic reach.